`group_by[]=actor` splits Usage and Cost Analytics API (beta) results on Claude Platform by the identity each request is attributed to. In every row, `group.actor` is an object, and that object's `type` field says which kind of identity it describes: a user, a service account, a federated cloud identity, or an API key. One case has no object at all. Usage that can't be attributed to any identity comes back with `actor: null`.

```text
GET /v1/organizations/analytics/usage?starting_at=2026-09-01T00:00:00Z&ending_at=2026-09-08T00:00:00Z&group_by[]=actor
```